A camera-rental shop's developer already knows which of her tasks need a tight leash and which can be left to Claude's judgment. She is unsure what to put on the page for each: sentences, a code outline or a finished command.

In an Agent Skill on Claude Platform, each degree of freedom, meaning how much latitude the instructions leave Claude, has its own form.

| Degree of freedom | Form of the instructions |
|---|---|
| High | Text-based instructions |
| Medium | Pseudocode or scripts with parameters |
| Low | Specific scripts with few or no parameters |

Recommending lenses for a shoot depends on context, so she writes it as plain text. Rental summaries follow a preferred pattern with some variation, so they get pseudocode or a script with parameters. The fragile end-of-season inventory reset gets one specific script with few or no parameters.